When an organization wants to define or alter which members one of its own Plugins is for, it writes an installation setting. Such a setting can be made at two scopes: the entire organization, or a single RBAC Group. Both setting a value and changing it go through the same `POST` request in the Claude API:

```
POST /v1/organizations/plugins/{plugin_id}/installation_settings/{target}
```

The endpoint is in beta and is called Set Plugin Installation Setting.